An inspector on a turning line checked every shaft in the run, and every one passed. When a supervisor asks whether something was going wrong during that run, he cannot see how, since nothing was rejected. The root-cause-capa skill in Anthropic's Claude for Manufacturing plugin explains what part-by-part inspection misses. It says the point of SPC, statistical process control, is "to catch the process that is fully in spec and clearly heading out." Its example is a run where every part passed but the last forty measurements sat above the centreline and trending. That is a different finding from a single bad part, and no individual inspection would ever flag it. To see it, the skill has Claude plot the measured characteristic across the run and the preceding runs against control limits computed in code.